Between two calls, a senior partner wants to check on the Whitmores' private equity holdings but cannot remember any command. She does not need one. The alts-brief skill in Anthropic's Claude for Financial Advisors plugin, which prepares a brief on a household's alternative investments ("alts"), triggers on ordinary phrasing as well as on "/alts-brief". Its listed triggers include "alts brief", "prep the [client]'s alts review", "what's going on with [client]'s PE/private investments" and "how's [client] doing on their alts", where [client] stands for the name. Beyond those phrases, it triggers on any request to review a household's alternative investment positions before a meeting. Typing "what's going on with the Whitmores' PE investments" in Claude Cowork fits one of those patterns and also supplies the client name, which is the skill's required input.